Object entries and `$packageManagers` (a value standing for GitHub and common package sites) joined Claude Desktop's `allowedEgressHosts` key in v20.3155.1 on 2026-12-24, with compatibility warnings. Older versions skip both, so a list holding nothing else lets those versions reach no host. When the list comes from claude.ai's admin settings, it instead counts as unset for them, and for Claude Code in a terminal. In a Claude apps gateway's `gateway.yaml`, using these entries under the older name `coworkEgressAllowedHosts` keeps the gateway from starting.